**Q: Where are Managed Agents agents in the Rust client? I want to create one, read it back and change it later.**

The Anthropic Rust SDK places them in the beta part of the client, at `client.beta().agents()`. These four methods cover creating, reading, changing and listing:

```text
create(AgentCreateParams)      POST /v1/agents             -> BetaManagedAgentsAgent
retrieve(AgentRetrieveParams)  GET  /v1/agents/{agent_id}  -> BetaManagedAgentsAgent
update(AgentUpdateParams)      POST /v1/agents/{agent_id}  -> BetaManagedAgentsAgent
list(AgentListParams)          GET  /v1/agents             -> Page<BetaManagedAgentsAgent>
```

Awaiting `create`, `retrieve` or `update` gives you a single `BetaManagedAgentsAgent`, and awaiting `list` gives you a page of them. The `update` method shares its path with `retrieve` but uses `POST` where `retrieve` uses `GET`.